**Q: Can I use one wildcard path to mask a whole bunch of credential files in the Claude Code sandbox?**

No, give each file its own entry in `sandbox.credentials.files`. A `mask` entry falls back to `deny` for certain paths, such as a glob, a file larger than 8 MiB, or a file that isn't UTF-8. After the fallback, sandboxed commands are blocked from reading the path altogether, instead of getting a sentinel copy whose real value the sandbox proxy fills in on outbound requests.

A related point if you switch an entry's mode by hand: mask fields such as `extract` or `injectHosts` left on a `"mode": "deny"` entry are accepted by Claude Code but have no effect.